Two Owners at sister companies compare their Claude usage pages. Neither sees a cap on code review spending, and they wonder whether they face the same situation.

They may not. At **Organization settings > Usage**, the **Claude Code Review** row under **Services** can begin without a limit, and this matters once a Claude Approvals policy, which sets who must approve GitHub pull requests, starts billed reviews.

The first Owner's row shows a dash where the limit goes. A monthly limit is set for her when a policy's first billed review starts, and she can change it once the amount shows.

The second Owner's company turned on Code Review before adding its policy. His row has no limit until he sets one, by opening the row's menu and selecting **Edit spend limit**.